At a university research institute, the data engineering group is eager to try two Claude Code features, while the library systems staff and the web team have not prepared for them. Tomás, who administers the institute's Claude Enterprise account, would like to give the eager group access now and let the others follow later.

A staged rollout like this is possible because Claude Code cloud sessions and Remote Control are permissions in Enterprise custom roles. Anthropic's claude.com changelog says an organization can now roll them out "to the teams that are ready instead of the whole organization at once."

Tomás's path is to edit the custom role that his data engineers hold, in admin settings, and set the two permissions on it. The roles for the other teams can be edited the same way once those teams are ready.